After three weekends of work, Tomasz has a prototype that fixes an access problem he keeps hitting between his Model Context Protocol (MCP) client and several servers. He can't tell whether others share the problem, or whether the fix belongs in the protocol or only in his own code.

The MCP Authorization Interest Group exists to answer those questions. Its mission is to surface real-world authorization problems, decide whether they are worth solving, and decide whether they belong in MCP. It also gives authors a reliable place to present SEPs (proposals that go through MCP's SEP process), drafts for the ext-auth extensions repository, prototypes, and deployment results for cross-topic feedback. Tomasz can reply in the agenda thread in the `#auth-ig` Discord channel with his topic, his ask (feedback, decision, or awareness), and the time he needs on the call.